Before sending a heavier volume of requests to the Claude API, a developer may want to know the rate limits that are in effect right now. Anthropic made the current API rate limits viewable in its Developer Console on June 27, 2024. The view was a new tab, and it was called the Rate Limits tab.